`android/local.properties` must point to the Android SDK directory for command-line Android runs of a Zoom Video SDK React Native app. The setup guide of the Zoom plugin, a partner-built plugin in Anthropic's knowledge-work-plugins repository, sets the location with the `sdk.dir` property. Its Windows example escapes both the colon and the backslashes:

```properties
sdk.dir=C\:\\Users\\<user>\\AppData\\Local\\Android\\Sdk
```